**Q: What's the one-line pitch for the AirOps AI Marketing Platform?**

Its Claude Marketplace listing sums it up this way: "Turn AI discovery into revenue with AEO strategy, multichannel execution, and agents for marketers." The stated goal is revenue from AI discovery, and the line names three means of getting there. The first is AEO strategy, the second is execution across multiple channels, and the third is a set of agents built for marketers. That sentence is the listing's statement of what the product aims to do, and the same listing tags the AirOps product as an AI search platform powered by Claude.